`TUNNEL_DOMAIN` and `TUNNEL_ID` hold a Claude Enterprise MCP tunnel's domain and ID on Docker Compose. To correct a wrong one, edit it in the `.env` file of the first host. Helm installs keep the equivalents in their values as `tunnel.domain` and `tunnel.id`. An Owner reads the right values on the correct tunnel's page in claude.ai. Edit each value that is wrong, and don't deploy the change yet. With Argo CD, turn off automated sync beforehand.